**Q: Does any current Claude model still take a fixed number for thinking tokens? I assumed at least Haiku would.**

Claude Haiku 5.5 doesn't. A request with `budget_tokens` gets a 400 there, as it does on Claude Opus 5.6, Claude Sonnet 5.6, Claude Opus 5.5, Claude Opus 5, Fable 5, 5.1 and 5.2, Opus 4.8 and Opus 4.7. Adaptive thinking takes its place:

```json
{"thinking": {"type": "adaptive"}}
```

On Claude Haiku 5.5, pair that with `output_config.effort`. Older models still accept `budget_tokens`, with one rule: it must be strictly smaller than `max_tokens`. A budget equal to or larger than `max_tokens` also produces a 400.